**Did a folder move change sharing with the whole organization?**

After an artifact folder moves, its direct and indirect containing folders may give the whole organization a different highest access level than before. The Claude Compliance API (`GET /v1/compliance/activities`) summarizes this in `organization_sharing_change` on the `claude_artifact_folder_moved` activity. Newly present access is `gained`, vanished access is `lost`, a higher or lower level is `raised` or `lowered`, and an equal level or none at all is `unchanged`; `unspecified` is listed too. The comparison uses sharing saved on those folders, not the moved folder's own, and may not match who can open them, as when organization-wide sharing is off. An undeterminable result leaves the field absent.